**Do we need a second bucket for replies to Anthropic?**

*I figured Anthropic drops Safety Cases in one bucket and we upload answers to another. Should I provision an outbound bucket?*

One bucket carries both directions. In Enterprise Frontier Safeguards (beta), a Safety Case is Anthropic's request that your team investigate a set of messages. Anthropic writes it as JSON to `review-cases/<id>.json` in your Case bucket. It adds a Transcript, a readable copy of the prompt and response, for each message that it has a copy of, so some messages may have none.

After investigating, your team writes a response file under `review-responses/` in that same bucket. Closing the case is Anthropic's step. These paths are for Amazon S3. In a Google Cloud Storage bucket built from the Claude Console's Terraform file, each path starts with your organization ID folder.